**Q: Surely a model acting as judge can tell padding from substance without being told? I haven't put anything about length in the rubric.**

The audit checklist in Anthropic's eval-audit-and-sweep skill says otherwise. It names verbosity bias as one of the biases LLM judges (models used to grade outputs) bring with them: left uncontrolled, judges reliably prefer longer answers even when the extra length adds nothing. The checklist, found in `references/audit.md` of the cwc-workshops GitHub repository, looks for one of two controls. Either the rubric tells the judge not to reward length for its own sake, or the outputs are length-normalised. An eval with neither control leaves this bias uncontrolled.